**Prompts and notices about two credentials in Claude Code**

A new user setting up Claude Code may be asked to confirm an authentication method; that question appears when an API key has been detected in the environment. The same user might see an alert about possible unexpected API charges once login succeeds, which means the subscription and the environment key are active together. These two messages are Claude Code's authentication conflict warnings, and the key behind them comes from the `ANTHROPIC_API_KEY` variable.